Engagement metrics, in the L1 (health indicator) tier of the metrics-review skill from Anthropic's product-management plugin, ask whether active users are getting value. They are DAU/WAU/MAU (daily, weekly and monthly active users), the DAU/MAU ratio or stickiness (the fraction of monthly users who come back daily), core action frequency, session depth and feature adoption. Retention metrics, in the same tier, ask whether users are coming back. They are D1, D7 and D30 retention, cohort retention curves, churn rate (percentage of users or revenue lost per period) and resurrection rate (percentage of churned users who come back).